Priya maintains a Django shop and has defined a helper agent in Claude Code that renames fields across templates. She is tired of approving each of its edits by hand, although she still wants prompts in her own conversation.

The helper is a custom subagent, an assistant with its own context window and system prompt. Its frontmatter takes a `permissionMode` field:

```yaml
---
name: field-renamer
description: Renames model fields across templates
permissionMode: acceptEdits
---
```

The field uses the modes' config values: `default` (Manual mode, also written `manual`), `acceptEdits`, `auto`, `dontAsk`, `bypassPermissions` and `plan`. A subagent with no value inherits the main conversation's permission mode. A value that is set isn't always honored, because the main conversation's mode decides whether Claude Code uses it. Priya's conversation is in `default`, so her helper runs in `acceptEdits`.